**Which Claude for Legal skill writes which workbook**

Legal teams that need results in Excel can pick a skill from Anthropic's Claude for Legal plugins by the workbook they want. A renewal register ordered by cancel-by date comes from `commercial-legal:renewal-tracker`. For a compliance register carrying deadline columns, the skill is `corporate-legal:entity-compliance`. An element-by-element claim chart with columns for citations is the output of `litigation-legal:claim-chart`, while a multi-sheet `.xlsx` containing a sources sheet is written by `corporate-legal:tabular-review`.